# Three ways to control output tokens on the Claude API

Claude decides when a response is finished, so lowering output spend on the Claude API means giving the model tighter constraints. The Claude Cookbook guide "Cost Optimization on the Claude API", published August 9, 2026, names three levers, each suited to a different situation.

**The ceiling.** `max_tokens` caps the tokens generated in a single response. The model never sees the value, so a response that reaches it is cut off mid-thought. Size it to the largest legitimate response plus some headroom, and let it catch runaways.

**The shape.** Everyday responses get shorter when the prompt states exactly what a complete answer looks like and includes an example, while `max_tokens` stays generous. A claims-adjudication prompt might end like this:

```
Respond with exactly one line and nothing else:
DECISION: <APPROVE|DENY|SUPERVISOR|FRAUD> | AMOUNT: $<n> | REASON: <≤20 words>
Example — DECISION: APPROVE | AMOUNT: $3700 | REASON: covered collision, clean history, within authority.
```

**The early exit.** A stop sequence is a string that you specify, and generation ends when that string appears in the output. Where `max_tokens` counts tokens, a stop sequence watches content, which makes it the content-aware complement to the token ceiling. It helps in two cases: when you know precisely how a valid response ends, and when you want to catch and prevent runaway errors. The guide's third lever is a particular use of it, a sentinel string registered for the cases where bailing out early is the right answer.

| Situation | Lever |
|---|---|
| An occasional response runs away | `max_tokens` |
| Normal responses are longer than needed | Exact output shape in the prompt |
| The model should give up early | Stop-sequence sentinel |